# Design note: which issuers will our authorization server trust?

**Context.** Our MCP server is sold to business customers, and each customer has its own identity provider (IdP). To support the MCP Enterprise-Managed Authorization extension, our authorization server must accept an ID-JAG (Identity Assertion JWT Authorization Grant) issued by the customer's IdP and answer with an access token. We compared four candidates on where the grant comes from and on release status.

**Descope (Available, both roles).** Acting as the MCP server's authorization server, Descope checks each ID-JAG against trusted issuers set per tenant and returns a Descope access token. Its Agentic Identity Hub can also issue ID-JAGs for agents through token exchange.

**Auth0 (early access, accepting).** Through Cross App Access for Resource Apps, Auth0 validates grants from an external OIDC or SAML enterprise connection. The early access applies to the Enterprise, B2B Pro and B2B Essential plans.

**Okta custom authorization servers (Available).** With Okta for AI Agents, they accept ID-JAGs through the JWT bearer grant. The documented case is grants that Okta itself issued, which matters to us because not all of our customers use Okta.

**WorkOS AuthKit (early access, accepting).** We would ask WorkOS to enable Cross App Access for each environment, and after that no server code changes are needed. It is not supported with Standalone MCP Auth, so that setup would disqualify this option.

**Outcome.** Per-tenant trusted issuers match our one-IdP-per-customer model, and Descope's support carries no pre-release label. We will prototype with Descope first and keep Auth0 and WorkOS AuthKit as alternatives, subject to their early access gates.